**Piping `claude remote-control` output to a log file gives "Workspace not trusted" and exit code 1. Fix?**

Trust the directory from a terminal first. Claude Code's Remote Control server mode, started with `claude remote-control` or its alias `claude rc`, needs a trusted directory. In a directory you haven't trusted, it has to ask you, and it can't ask when standard input or standard output is redirected or piped. It then exits with code 1:

```text
Error: Workspace not trusted. Please run `claude` in /Users/you/project first to review and accept the workspace trust dialog.
```

Open a terminal in that directory, run `claude`, accept the workspace trust dialog, and rerun your original command. The home directory is an exception, because trust for it is never saved. Start Remote Control from a project directory instead.